`Effort`, set as `OutputConfig.Effort` on a request in the Anthropic C# SDK, adjusts how deeply Claude Opus 5.6, Claude Sonnet 5.6 and Claude Opus 5.5 think. Thinking is always on for these three models, so the `Thinking` property offers no such control. A thinking budget (`ThinkingConfigEnabled` with `BudgetTokens`) is answered with a 400, and so is `ThinkingConfigDisabled`. A request should omit `Thinking`, or send the equivalent `ThinkingConfigAdaptive`, and express the desired depth through effort.